**Q: Am I right that Claude Code comes with the Claude Team plan? What's the price?**

Yes, Claude Code is included. The Team plan starts from $20 per seat per month, billed annually, with self-serve seat management and additional usage at standard API rates. Tax isn't included, usage limits apply, and Anthropic may change prices and plans. Claude Code on Team comes with Code Review, scheduled tasks (beta) and contribution metrics (beta). The plan also covers Claude Cowork, Artifacts, Claude Tag, Microsoft 365 and enterprise search. For administration it has SSO, central billing, admin controls, mixed seat types and up to $500 a month in pooled API credits.